**Could someone show me a working example? My Managed Agents job needs npm, its MCP servers and `api.example.com`, with everything else closed.**

Use the deny-by-default `limited` policy in your Claude Managed Agents (beta) environment and open those three things:

```json
{
  "networking": {
    "type": "limited",
    "allow_package_managers": true,
    "allow_mcp_servers": true,
    "allowed_hosts": ["api.example.com"]
  }
}
```

`allow_package_managers` permits PyPI, npm and similar registries. `allow_mcp_servers` permits the MCP server endpoints configured on the agent, so they need no `allowed_hosts` entries. Both flags default to `false`. The bare hostname matches exactly `api.example.com`.

Note one side effect: under `limited` networking, `allowed_hosts` also applies to the `web_search` and `web_fetch` tools, so `api.example.com` becomes reachable by them too. The two flags add no hosts for those tools.